For budget reasons, a language-learning app grades students' sentences with a smaller Claude model. Its developer has been asking that same model to explain its own eval failures, believing that a fair tuning process must use one model throughout.

The `/claude-api hillclimb` workflow separates two roles. The model under test is the one the app runs and the eval scores. Another role reads the transcripts of eval runs, diagnoses failures and proposes changes. That second role does not have to be filled by the model under test, and using a stronger model for diagnosis is often worth it.

The developer can keep the smaller model as the one under test, so scores still describe the shipped app, while a stronger model reads the failed gradings and suggests edits. The workflow may make this choice freely unless the user objects.